**Q: I keep seeing a "Raw Data Pipe" mentioned next to the Canvas API for Zoom on Windows. What is it, in plain terms?**

It is the second of two ways to show video with the Zoom Video SDK for Windows. The `video-sdk/windows` skill in the partner-built Zoom plugin (in the anthropics/knowledge-work-plugins repository) presents it as the advanced alternative to the Canvas API. With the Canvas API, the SDK draws video directly into your window handle and you do no YUV conversion. With the Raw Data Pipe, your application receives raw YUV420 frames and takes over rendering itself, which includes converting the frames and drawing them. The skill calls it best for custom video processing, effects, recording and computer vision, and it recommends the Canvas API for most other cases.